**The `created_by` field of a PluginVersion**

`created_by` identifies who uploaded a Plugin version. It appears on the PluginVersion object returned by the Claude API's Create Plugin Version endpoint and is null when the uploader was not recorded. A sample response shows `type: "user_actor"`, an `email_address` and a `user_id` prefixed `user_`:

```json
"created_by": {
  "email_address": "user@example.com",
  "type": "user_actor",
  "user_id": "user_01WxYzAbCdEfGhJkMnPqRsTu"
}
```

The Plugins API is open to Claude Enterprise organizations only. Claude Platform (Claude Console) organizations and organizations with HIPAA readiness enabled do not have it.